Two services at a freight broker both ask Claude Opus 5.6 to compare shipping quotes. One request spells out a reasoning setting and the other says nothing about it, and an engineer suspects that the second service is getting answers with reasoning turned off.

The two requests use the same setting. On Opus 5+ and Sonnet 5+, a Claude API request that has no `thinking` parameter runs with adaptive thinking, exactly as if it had passed `thinking: {type: "adaptive"}`. This call in the Anthropic Python SDK therefore already has it:

```python
with client.messages.stream(
    model="claude-opus-5-6",
    max_tokens=64000,
    messages=[{"role": "user", "content": "Compare these three freight quotes: ..."}]
) as stream:
    for text in stream.text_stream:
        print(text, end="", flush=True)
```

That default is stated for Opus 5+ and Sonnet 5+. For the Opus 4.6+ and Sonnet 4.6+ models that come before version 5, write `thinking={"type": "adaptive"}` in the request.